**The catering order nobody was asked about**

A catering company's Go app requires the chef's sign-off before its Claude Managed Agents session places a supplier order. The kitchen tablet lost its connection just as a sign-off was requested. The app came back, marked old events as seen, and the agent has done nothing since.

Reconnecting leaves paused tool calls paused. A call evaluated as `ask` waits for the client's decision, so while listing history with `ListAutoPaging`, look for an `ask` that has neither a confirmation nor a result. Answer it as the regular Go SDK stream loop would:

```go
_, err := client.Beta.Sessions.Events.Send(ctx, session.ID, anthropic.BetaSessionEventSendParams{
    Events: []anthropic.BetaManagedAgentsEventParamsUnion{{
        OfUserToolConfirmation: &anthropic.BetaManagedAgentsUserToolConfirmationEventParams{
            ToolUseID: pausedEventID,
            Result:    anthropic.BetaManagedAgentsUserToolConfirmationEventParamsResultAllow,
        },
    }},
})
```

`pausedEventID` is the paused event's ID. Send `anthropic.BetaManagedAgentsUserToolConfirmationEventParamsResultDeny` instead when the chef refuses or nobody is attending. Live `ask` calls get the same handling.